Measurable economic returns were already arriving from AI agent investments at 80% of organizations, by their own report. Anthropic introduced this result with the words "Perhaps most notably" in its article of December 9, 2025. The number comes from the survey of technical leaders that Anthropic and the research firm Material conducted for the 2026 State of AI Agents Report.